**Multi-turn tool use (Claude API)**

Multi-turn tool use is the pattern in which Claude sends more than one tool request, one after another, before it gives a final answer to a single user question. It appears in applications built on the Claude API that offer Claude multiple tools, meaning functions that Claude can ask the application to run. One question can therefore produce several exchanges between the application's server and Claude. The application has to manage this sequence of requests and results automatically.